An AgentCore session can start normally even when the caller prints "Warning: Error processing response stream: a bytes-like object is required, not 'str'". HTTP 200 comes back from the invocation, and the container goes on to run asynchronously. This finding is recorded in LEARNINGS.md, the deployment notes of Anthropic's riv2025-long-horizon-coding-agent-demo, an archived repository built for AWS re:Invent 2025. Those notes blame a bytes vs. str mismatch bug in boto3's streaming event handler and describe the message as misleading but harmless. It surfaces in the parser that `invoke_agent.py` uses on the streaming response from `invoke_agent_runtime`.